# Decision Guide: Picking a PDF Tool for the Job

The multi-agent research system in the GitHub repository anthropics/claude-agent-sdk-demos ships a pdf skill with a companion file, `research-agent/.claude/skills/pdf/REFERENCE.md`. Titled "PDF Processing Advanced Reference", it goes beyond the main skill instructions with advanced features, detailed examples and extra libraries. Its performance tips match tools to tasks as follows.

**If the PDF is large:** Use streaming approaches rather than loading the whole file into memory. To divide a big file, use `qpdf --split-pages`. Work through the pages one at a time with pypdfium2, a Python binding for Chromium's PDFium library.

**If the goal is plain text:** The reference names `pdftotext -bbox-layout` as the fastest option.

**If the goal is tables or other structured data:** It recommends pdfplumber.

**If the text sits in a very large document:** It advises against `pypdf.extract_text()` in that case.

**If the goal is images:** According to the reference, `pdfimages` is much faster than rendering pages. Low resolution suits previews, and high resolution suits the final output.

**If the goal is filling in a form:** The reference says that pdf-lib, a JavaScript library, maintains form structure better than most alternatives. Form fields should be validated before processing begins.

| Task | Recommendation |
|------|----------------|
| Splitting a large file | `qpdf --split-pages` |
| Page-by-page processing of a large file | pypdfium2 |
| Plain text | `pdftotext -bbox-layout` |
| Structured data and tables | pdfplumber |
| Image extraction | `pdfimages` |
| Form filling | pdf-lib |